WIF offers a Claude Console organization a way to store fewer keys when automating its IP allowlist with the Admin API (beta). An automated job can use a short-lived token in place of a stored key, on the condition that the job's platform has an identity provider. For keys that remain necessary, use a secrets manager. Delete the ones you no longer use, including Console Admin API keys that you created before you started using this API.